**Q: Another team took over accessibility reviews at my company. How do I remove that category from my review framework in the claude-for-legal Product Counsel plugin?**

You mark it as out of scope instead of deleting it. One guardrail in the `/product-legal:customize` skill, which edits the product counsel profile in Anthropic's product-legal plugin, tells Claude never to delete a section. If you ask to "remove" a review category, meaning one of the topics that launches are reviewed against, Claude is to offer to mark it with this label:

```
[Not in scope — route elsewhere]
```

The skill also has Claude name the plugin or team that picks the category up. In your case, that would be the team that now handles accessibility.